**Where shared doc or sheet content goes when a guest uses Claude**

Content from a doc or sheet can end up in a chat that belongs to the person you invited. This happens when an invitee (email invitations are in beta) asks Claude to work on a doc made with Claude Docs or a sheet made with Claude Sheets: the material Claude reads joins a chat in the invitee's account. Claude works within the access you granted and handles only some of the actions that access permits. The invitee begins such a chat by clicking "Start chat."